Customers of an AI gateway startup set spending caps per model family, such as one cap for all Opus usage. The gateway splits each model `id` on hyphens to guess the family and throws an exception when the guess matches nothing.

The Claude Models API (`models/list`) removes the guesswork with a `line` field on every model, which names the model line it belongs to. Claude Opus 4.5 and Claude Opus 4.6 both report `opus`, so they fall under the same cap with no string parsing. Read `line` directly instead of inferring it from the `id`.

Two cases need a branch in the gateway's code. A model that belongs to no line has `line` set to `null`. Anthropic might also add more lines, so the set of values isn't fixed. Sending both cases to an "other" bucket, or creating buckets as values appear, avoids the exception.